**Is there a way to book a doctor's appointment through Claude?**

Yes. Zocdoc, a service for finding and booking medical care, is listed as a plugin in the Claude marketplace, and the listing page has an "Add to Claude" button. The listing sums up the plugin this way: "Find in-network doctors, see ratings from real patients, and book instantly." In practice the Zocdoc plugin covers three things from within Claude: locating in-network doctors, showing the ratings that real patients have given them, and booking an appointment instantly.